**Reaching merchant-mcp-server during development**

merchant-mcp-server, the MCP server that the hosted merchant agent calls in Anthropic's anthropics/commerce-agents repository, should be reached through an HTTPS tunnel during development. The tunnel has two jobs: it terminates on loopback, and it rewrites the `Host` header to `127.0.0.1:<port>`. When the header is left unrewritten, the server's DNS-rebinding check answers the request with HTTP 421.